**Removing additional headers on a self-hosted Agent Proxy**

Header removal is a setting on the Claude Tag self-hosted Agent Proxy, the public beta proxy you run in your network for sessions in a self-hosted environment. The proxy already removes `Authorization` and `Proxy-Authorization` before its check, the request description it sends Anthropic ahead of forwarding. You can set it to remove more headers. For each header you remove, Anthropic receives the name but not the value. The setting has a second effect: a header you remove also disappears from the requests the proxy forwards, so the destination host doesn't receive it.